**The `case_ids` field of a compliance review notice**

`case_ids` is an array of strings on each notice returned by List Review Notices (`GET /v1/compliance/review/notices`) in the Claude API's beta Compliance API. It holds the IDs of the cases that the notice is about, each in the form `rvc_...`. The array is empty when the notice is about the whole organization, so code that reads notices should handle an empty array as a valid value.